**Accepting a suggested change removes your approval in pr-review-crew**

A reviewer who accepts one of the crew's suggested fixes has committed to the pull request, and from then on that reviewer's approval is not counted. The rule covers every committer and also the person who opened the pull request. An approval qualifies only if it comes from someone with write access who authored none of the commits and whose most recent review approves the current head. These are the counting rules of `review-crew / people`, the check in Anthropic's pr-review-crew quickstart.